**Q: Too many subagents. What do I put in Claude's prompt to rein it in without banning delegation?**

Tell Claude explicitly which jobs justify a subagent (a helper it delegates work to) and which don't. Anthropic's sample wording:

```text
Use subagents when tasks can run in parallel, require isolated context, or involve
independent workstreams that don't need to share state. For simple tasks, sequential
operations, single-file edits, or tasks where you need to maintain context across steps,
work directly rather than delegating.
```

Delegation stays available for parallel work, isolated context, and independent workstreams. Simple tasks, step-by-step operations, edits to one file, and anything needing context carried between steps go to Claude directly. The guidance is relevant to Claude Opus 4.6, which has a strong tendency to use subagents, and Claude Opus 5, which delegates more readily than prior models.